# Troubleshooting: the account-intelligence agent rates A-2201 "Strong"

**Applies to:** the account-intelligence breakout of Anthropic's Agent SDK workshop (anthropics/agent-sdk-workshop).

**Symptom.** Asked about A-2201 (Pelledryn Data Sciences), the agent reports "HEALTH: Strong", predicts a smooth close, recommends a standard renewal and suggests bundling an expansion conversation. The departure of the executive sponsor goes unmentioned, so the answer is wrong.

**Likely cause.** This output is typical of a surface-level system prompt such as:

```
You are an account intelligence assistant. When asked about an account, summarize its health and recommend next steps.
```

Under that prompt the agent summarizes the account record without checking interaction history or the sales playbooks. Everything in `customers.json` for this account is favorable: usage is up 40% quarter over quarter, 22 of 25 seats are active, no support tickets are open, and the positive December quarterly business review called the platform "essential to their workflow". A summary of those items alone is a dashboard readout.

**Fix.** Add instructions that tell the agent where to look.

| Instruction in the prompt | What the agent does | What it finds |
|---|---|---|
| "Review interaction history" | Calls `get_ticket` and `list_open_tickets` | INT-0917, the email about the sponsor leaving |
| "Check the sales playbooks" | Searches the knowledge base | `kb-churn-signals`, the churn playbook |

**Why the fix works.** In this breakout the system prompt sets how deeply the agent investigates. Told to summarize health, the agent summarizes. Told to check the playbooks, it reaches the rule that sponsor departure trumps usage metrics.